An administrator who manages a retailer's Claude Enterprise account has been told to enable content inspection for the whole company. Merchandisers work in chat, engineers in Claude Code and analysts in Cowork, and several teams have added their own connectors. He asks how many places he has to configure.

For inference hooks, the answer is one. Anthropic's inline data loss prevention (DLP) feature, available in beta to Claude Enterprise customers from August 5, 2026, is turned on once at the organization level. That single configuration applies to Claude Enterprise surfaces such as chat, Claude Code and Cowork. It also covers tool calls made through MCP connectors, skills and plugins, the routes by which tools are connected to Claude. Once it is on, the retailer's DLP server checks prompts and tool responses before they reach the model.